A moving company's estimate assistant has a backlog of four tickets. Record each call to Claude. Try again under the company's own rules. Mark outgoing requests with extra information. Send a request to a different model when Claude declines it. None of the tickets belongs to one screen, because each touches all calls.

Needs that span an application this way are called cross-cutting concerns, and the Anthropic SDK handles them with middleware, also called an interceptor. It runs your code before the HTTP client sends a request and after the response is received. The four tickets match its intended uses: logging, custom retries, request annotation, and a fallback model for declined requests.

Write a middleware as a function and pass it when creating the client, as in Python's `Anthropic(middleware=[first, second])`. Middleware runs on every attempt, including the SDK's automatic retries.